A company building a terminal assistant for database migrations on Claude Sonnet 5 designed it to stop and ask the engineer a question after every small step. The team now wants better results and less token spend per finished migration, and wonders which parts of the design to change.

Three changes maximize both performance and token efficiency in coding products on Claude Sonnet 5. First, run the model at `xhigh` or `high` effort. The effort parameter trades intelligence against token spend; `high` is the default on this model, and `xhigh` is the recommended setting for the hardest coding and agentic work. Second, add autonomous features to the product, such as an auto mode in which the assistant continues by itself. Third, cut the number of human interactions that the product requires, so the engineer is not asked to respond at each step.